**Minimal disruption from Anthropic's web crawling**

Causing as little disruption as possible to websites is a stated aim of Anthropic's crawling, which it carries out with ClaudeBot, Claude-User and Claude-SearchBot. Anthropic pursues that aim in two ways. It takes care over the speed at which it crawls the same domains, and, where appropriate, it respects a setting that owners can place in their robots.txt file, the non-standard Crawl-delay extension.